An audit director expected a long list of new automated rules after a claims sweep and got only a handful. He asks whether something went wrong.

In the fraud-detection skill of Anthropic's anthropics/healthcare repository, a short list is the expected outcome. PROPOSE-DETECTORS.md describes five scrutiny gates under the heading "why most candidates won't make it." A candidate pattern becomes a deterministic detector proposal, meaning a SQL-based script stub, only if it passes all five:

1. Determinism: it can be written as a SQL predicate, with no LLM needed to fire.
2. Citation: it names a public rule or table.
3. False-positive sweep: it has no hits on the corpus's clean claims.
4. Non-duplication: the existing detectors D1-D22 don't already cover it.
5. Reference availability: the cited table is on hand or has a documented place to fetch it.

Failing any single gate rules out a deterministic proposal.